To space out a custom spinner tip in Claude Code or rank it above others, write it as an object. `cooldownSessions` (`0` to `1000`, default `0`) sets how many sessions pass before it returns. `priority` (`-10` to `10`, default `0`) puts higher values first among tips unshown equally long. Both required fields have limits: `id` allows 64 letters, digits, `.`, `_` or `-`, and the first of two duplicates wins; `text` is a single line of 500 characters at most, stripped of ANSI escapes and control characters, with whitespace collapsed. Such objects go in `spinnerTipsOverride.tips` in user, `--settings` or managed settings (v2.1.247 or later).

```json
{ "id": "gateway-errors", "text": "Check the gateway status page first", "priority": 2 }
```